**Three mistaken beliefs about the Claude Files API in C#**

**"File calls need a beta header."** That belief is out of date. The Files API is no longer in beta, and a C# program reaches it through `client.Files` with no such header. One condition applies: the Anthropic C# SDK has to be version 12.41.0 or later. Code written earlier that still attaches `files-api-2025-04-14` ought to be migrated away from it.

**"`Download` hands back the file's contents."** What `client.Files.Download` returns is an `HttpResponse`, an object whose body still has to be read. Two methods do that: `ReadAsString()` delivers the body as a string, and `ReadAsStream()` delivers it as a `Stream`. Saving to disk is thus a sequence of steps: request the file by ID, open the body, create the target, and copy.

```csharp
using System.IO;
using Anthropic;

AnthropicClient client = new();

using var download = await client.Files.Download("file_011CNha8iCJcU1wXNR6q4V8w");
await using Stream body = await download.ReadAsStream();
await using FileStream target = File.Create("output.csv");
await body.CopyToAsync(target);
```

Nothing reaches `output.csv` until the last line, where `CopyToAsync` moves the bytes from `body` into `target`.

**"An expiry guarantees that the file is deleted."** An upload can carry `ExpiresInSeconds`, a property of `FileUploadParams` that sets when the file expires. It is easy to read this as a deletion timer, but the feature does not guarantee deletion. Before any data-handling decision rests on it, the developer should consult what the Claude Platform Files API documentation says under File expiration.